Marguerite manages the computers at a publishing house, where editors leave their apps open for weeks at a time. Tonight she plans to push a newer Claude build to every device, and her checklist currently ends at "installation finished."

The checklist needs one more line. Her editors use Claude Desktop on third-party (3P), the standard Claude Desktop app with a managed configuration that activates third-party inference mode. After a new version of Claude Desktop on 3P is installed, any Claude Desktop apps that are still open should be restarted. Marguerite adds that restart as the step following installation; the guide "Restart open apps after you install a new version" covers the task.

If an editor later reports repeated crashes, a troubleshooting guide addresses the symptom "Claude keeps crashing after a new version is installed," and she can generate a diagnostic report for her Anthropic representative.